**Q: Did anyone review the Blast Radius mod before release, and what did they catch?**

An independent review before release found two problems in the step where this Claude Code mod measures what a risky command would touch. Both were fixed.

First, a file that a glob (wildcard pattern) matched and that was named like a `find` action, for example `-delete`, could be read as an action while measuring. Relative paths now go to `find` with `./` in front.

Second, a `cd` earlier on the command line was ignored, so the wrong folder was measured. The mod now follows `cd` and `git -C`.

Among the smaller fixes from the same review, sizes now use `du -k`, which works on macOS as well as Linux.